**Q: I assume only skills that add new abilities need evals, and a skill that captures our team's workflow can skip testing. Correct?**

No. Anthropic's position is that both kinds of Agent Skills benefit from evals, the tests in skill-creator that check Claude does what you expect for a given prompt, though they may need them for different reasons. Capability uplift skills, which help Claude do something the base model can't do or can't do consistently, may become less necessary as models improve, and evals tell you when that has happened. Encoded preference skills, which sequence steps Claude can already do according to a team's process, are more durable. They are only as valuable as their fidelity to your actual workflow, however, and evals verify that fidelity.